A procurement officer at a state agency routes most technology purchases through the cloud provider her agency already uses. In late October 2026 she wanted to add Claude and had heard that governments could get it cheaper. Her question was whether the lower price would show up if she bought it the usual way.

At the time of the announcement, it depended on the purchasing route. On October 27, 2026, Anthropic announced an agreement with the General Services Administration (GSA) giving government agencies 40% off Claude Enterprise, Claude for Government, and the Claude API. The discount applied that day to agencies buying directly from Anthropic. For purchases through cloud providers, Anthropic said it would apply "in the coming months." Her choices were to buy from Anthropic directly and get the discount right away, or to wait for the cloud provider route.